After a label redesign, a craft brewery's chats are full of discarded mock-ups that Claude produced. A developer writes a tidy-up script that collects the identifier of each mock-up and tries to remove the files one at a time. Some of the identifiers start with `claude_gen_file_`.

The Claude Compliance API does not support that for those files: a generated file with a `claude_gen_file_...` ID cannot be deleted on its own. Sending such an ID to the file endpoints (`/v1/compliance/apps/chats/files/*`) returns a 400 `invalid_request_error` that begins `Invalid claude_file_id format`.

A chat message's `generated_files` array holds two ID forms, so the script should sort entries by prefix and skip the `claude_gen_file_...` ones. Files with a `claude_file_...` ID are a separate case with their own deletion steps. The content and metadata of both forms can still be fetched through `/v1/compliance/apps/chats/generated-files/*`.